**Q: I'm modeling session states for a Compliance API exporter. Do on-device sessions go through a "not started yet" phase the way cloud ones do?**

No. Local sessions, the ones that run on users' machines, have no provisioning (`pending`) state. As a result, the 404 `Local session not found.` has no transient form, and there is no startup to wait for.

Remote sessions in the cloud behave differently. One can sit in `pending` with no transcript, and its messages endpoint returns `Remote session not found.` until the session starts. Only the remote side of your model needs that waiting state.

A separate local 404, `Local sessions are not available.`, can be temporary, but it describes the endpoints rather than an individual session.